Choosing the `self_hosted` environment type in the Claude Managed Agents beta raises the question of what drives that environment, and prebuilt components exist for the purpose. A developer working with them deals with SDK helper options, filesystem paths, environment variables and command-line flags. These components are the self-hosted workers, and the flags belong to `ant beta:worker`.